**Q: Compared with calling the Claude API directly, what do I lose on Claude Platform on AWS when it comes to task budgets?**

You lose the Mythos models and nothing else from the model list. Claude Mythos 5.2, Claude Mythos 5.1, Claude Mythos 5 and Claude Mythos Preview are listed for task budgets on the Claude API but not on Claude Platform on AWS.

That leaves 11 models on AWS:

- Claude Fable 5.2, 5.1 and 5
- Claude Opus 5.6, 5.5, 5, 4.8 and 4.7
- Claude Sonnet 5.6 and 5.5
- Claude Haiku 5.5

Task budgets are in beta on both platforms. They give Claude an advisory token allowance for an agentic loop through `output_config.task_budget` on the Messages API and require the beta header `task-budgets-2026-03-13`.